Back from a break, a frontend developer finds this in her Claude Code session, where she had left a development server going:

```text
Background command "<description>" is still running
```

The message means Claude is checking on a background command that stopped producing output while she was away from the terminal. Each check-in reads the full context, so usage climbs in a long session.

She has two ways to end the check-ins. Stopping the command from `/tasks` ends them. Because she can see the message, she can instead reply to Claude, which ends the check-ins and keeps the command running. The reply suits a server she still needs.

Check-ins on a subagent's commands don't show that message. For those, stopping the command from `/tasks` is the way to end them.